A valve maker reports a lower gross margin than last year, and the analyst covering it cannot yet say whether fewer units, weaker prices, a different blend of products or higher costs caused the drop.

Task 2 (Financial Modeling) of the initiating-coverage skill, in Anthropic's GitHub repository anthropics/financial-services, lists a tool for this among its special considerations for manufacturing/industrial companies: a gross margin bridge across volume/price/mix/cost. The bridge's four parts match the four explanations he is weighing.

The skill lists four other considerations for this company type. They are production capacity utilization, raw material costs and pricing, CapEx-heavy models (CapEx being capital expenditure), and working capital cycles. Manufacturing/industrial is one of three common model types that the skill singles out, alongside high-growth tech/SaaS and e-commerce/retail, each with its own list of considerations.